**Q: My understanding is that Horizons helped Hostinger keep new users and also reach people it couldn't serve before. Is that accurate?**

That matches what Anthropic's case study reports about Hostinger Horizons, the website and app builder that Hostinger powers with Claude. On retention, it says Hostinger shrank early-stage user churn, meaning new users leaving soon after they start. On reach, it says the company expanded its addressable market to include ambitious creators who previously couldn't navigate traditional website builders. The case study also lists a change in the building process itself: web creation went from a days-long technical challenge to a conversational process that takes just minutes.